**Q: I keep seeing "Claude Sheets" mentioned. What is it, and can it handle a big dataset?**

Claude Sheets is a spreadsheet built into Claude. You ask for a tracker, budget, or model, and Claude builds a working sheet. You, your team, and Claude then edit it together, all in the same cells at the same time.

Each sheet is an artifact, so every one you create is saved in the Artifacts tab. As for size, a single sheet can hold over 500,000 filled cells. The product is in beta and covers common spreadsheet work, with more being added over time. It is offered on Pro, Max, Ultra, Team, and Enterprise plans.